A computer science student wants his first Claude project to be a small helper that knows today's date, can count forward on the calendar and can nudge him before deadlines. He is unsure how many functions to write or where to draw the lines between them.

Claude Academy's course on Claude with Google Cloud's Vertex AI has an example agent of just this kind. An agent is Claude supplied with a goal and tools that it combines on its own, and the datetime example uses three tools:

- `get_current_datetime` returns the current date and time.
- `add_duration_to_datetime` adds time to a given date.
- `set_reminder` creates a reminder for a specific time.

These are the example's own tools, so the student would provide them to Claude himself. Each does one simple job, and the design relies on Claude's ability to combine them when a request needs more than one.